**Q: I want a flat report from the Usage and Cost Analytics API with a single line per linked customer. How should I shape the query? And will idle customers appear as zeros?**

Call either the usage endpoint or the cost endpoint of the Usage and Cost Analytics API. Make `user_profile_id` your only grouping, and don't send `time_bucket_width`. The result has one row for each user profile, which in Claude Platform OAuth Linked billing (beta) is the record that represents a customer in your organization.

Idle customers don't come back as zeros. A profile gets a row only if it had usage during the time range you asked for. If your report must list every customer, fill the gaps from the profile IDs you stored when linking them.